A cluster, in the digest of the Field monitor quickstart for Claude Managed Agents, is a group of posts that share a theme, whichever site they came from. The prompt has the agent title it by the claim or shift, for example "inference-time scaling beats more params for reasoning". The write-up begins with a one-paragraph synthesis and continues with the 2-3 strongest sources. It closes with a "so what" line stating whether the finding changes how a builder should do something today or is lab-only.